Amara, a backend developer at a travel startup, is about to open a pull request. Her branch adds a feature with tests, introduces a new data type for bookings, and updates several code comments. She is unsure which checks are worth running first.

The PR Review Toolkit (`pr-review-toolkit`), a plugin in Anthropic's `claude-plugins-official` repository, bundles six review agents, and its README names four for the stage before a PR is created. It recommends pr-test-analyzer to check test coverage. It recommends comment-analyzer if comments were added or modified, and type-design-analyzer if types were added or modified. Finally, code-reviewer does a final sweep.

Amara's branch touches both comments and types, so all four apply. A branch that changed neither would call for only pr-test-analyzer and code-reviewer.